# Pull request review: a shell health check for the Claude Messages API

**Change under review.** A teammate added a short script that confirms, from a developer's laptop, that the Claude API answers. It uses cURL to send one raw HTTP request to Claude Opus 5.6.

```bash
curl https://api.anthropic.com/v1/messages \
  -H "Authorization: Bearer $(ant auth print-credentials --access-token)" \
  -H "anthropic-version: 2026-10-21" \
  -H "content-type: application/json" \
  -d '{
    "model": "claude-opus-5-6",
    "max_tokens": 1024,
    "messages": [{"role": "user", "content": "Hello, Claude"}]
  }'
```

**Comment 1, URL.** Correct. The Messages API lives at `https://api.anthropic.com/v1/messages`.

**Comment 2, authorization.** The bearer token comes from `ant`, the Claude Platform CLI. The shell runs `ant auth print-credentials --access-token` inside `$(...)` and places the output after `Bearer`, so no credential is typed into the script.

**Comment 3, other headers.** Both are present: `anthropic-version` with the value `2026-10-21`, and `content-type` with `application/json`.

**Comment 4, body.** The `-d` option carries JSON with three fields. `model` holds the model ID, `max_tokens` is set to 1024, and `messages` is an array whose objects each have a `role` and `content`.

**Comment 5, scope.** The description says that this check may later run in CI. On Claude Platform the credential follows the location of the code. CLI sign-in is the method for a developer's own machine, while CI, like a server with an identity provider, uses Workload Identity Federation. Please note that in the script's header comment before merging.

**Verdict.** Approved for local use.